The clinical-trial-protocol skill (anthropics/healthcare GitHub repository) carries a disclaimer stating that it provides a preliminary clinical study protocol based on NIH/FDA guidelines and similar trials. According to that disclaimer, the output does not constitute:

- an official FDA or IRB (institutional review board) determination or approval
- medical, legal, or regulatory advice
- a substitute for professional biostatistician review
- a substitute for an FDA Pre-Submission meeting
- a guarantee of regulatory or clinical success